Claude Models on Google Cloud comes in two offerings, Google managed and Anthropic managed, and both list Claude vision (image input) as stable. They are not alike in the details. The Google managed offering accepts base64 image sources only, and its request size limit is lower than the Claude API's. The Anthropic managed offering is listed as stable without any note of that kind.